"Always start with the default model and effort level" is a Claude Enterprise switch in Organization settings > Models. When it is on, every new conversation starts on the org's default model and default effort level (how much thinking Claude applies). Without it, the model picker is sticky, so new conversations start on whatever model a member last used. Members can still change both model and effort within a conversation.